**Q: Short version, please: where does the Claude Compliance API fall short on scheduled tasks?**

It has four gaps. The remote session list, available only to Claude Enterprise organizations, returns cloud runs of Cowork scheduled tasks, with these limits:

1. Most runs of Claude Code cloud scheduled tasks are absent from that list. A run can appear when it belongs to a project in the new projects experience.
2. No endpoint lists, retrieves, or deletes the tasks themselves.
3. The Activity Feed has no record of a user creating, editing, or deleting a task.
4. Deleting a task deletes the sessions that its runs started. The Compliance API cannot recover them, and the Activity Feed does not log those deletions.

Because of the fourth gap, export any transcripts you must keep on a regular schedule.